Alanine counts toward the longest hydrophobic run (A/F/I/L/M/V/W/Y) but is deliberately excluded from the hydrophobic share of unbound surface (F/I/L/M/V/W/Y). That difference marks the two hydrophobicity groups in the Binder Gauntlet developability descriptors. The surface group adds the largest hydrophobic surface region, given unbound and again without interface residues, and the hydrophobic share of what stays exposed in the complex. The sequence group adds GRAVY, which is mean Kyte–Doolittle hydropathy, the peak 7-residue mean hydropathy, a count of 7-residue windows averaging ≥ 1.5, and the F, W, Y aromatic fraction.